**What format is the time zone on a deployment's cron schedule in the Anthropic Terraform provider?**

It is an IANA timezone identifier. The `anthropic_beta_deployment` data source exposes it as the read-only string `schedule.cron.timezone`, with values such as "America/Los_Angeles" or "UTC". The attribute sits in the nested `cron` object of `schedule`, next to `expression`, `last_run_at` and `upcoming_runs_at`. For a deployment that has a schedule, it can be output like this:

```hcl
data "anthropic_beta_deployment" "example" {
  deployment_id = var.deployment_id
}

output "schedule_timezone" {
  value = data.anthropic_beta_deployment.example.schedule.cron.timezone
}
```